# Decision guide: which Claude Code limits can be switched off?

Claude Code's limit variables differ in what happens when they are unset, set to zero, or given a bad value. Start from the thing you want to bound.

**Parallel tool calls.** Choose `CLAUDE_CODE_MAX_TOOL_USE_CONCURRENCY` (v2.1.348 or later) to restrict how many tool calls from a single reply by Claude run simultaneously. To have no cap, leave it unset.

**Agentic turns.** Choose `CLAUDE_CODE_MAX_TURNS` for a turn cap that applies when no explicit limit is passed. It does the same job as `--max-turns`, and the flag takes precedence if both are present. An invalid value is not a way to remove the cap: anything other than a positive integer produces a startup error.

**Web searches.** Choose `CLAUDE_CODE_MAX_WEB_SEARCHES_PER_SESSION` (v2.1.212 or later) when 200 WebSearch calls is the wrong number. It can be raised without an upper bound but can't be turned off, because values other than positive whole numbers are ignored. Calls beyond the cap return a notice that tells Claude to proceed with the information already collected and mention this in its answer.

**Subagent nesting.** Choose `CLAUDE_CODE_MAX_SUBAGENT_SPAWN_DEPTH` (v2.1.217 or later) to set how many layers of subagents may exist under the main conversation. The default of 3 lets subagents spawn others until the third layer, and `1` stops nesting entirely. The limit itself is adjustable but not removable, as only positive whole numbers in plain digits are read.

**Foreground time for MCP tool calls.** Choose `CLAUDE_CODE_MCP_AUTO_BACKGROUND_MS` (v2.1.212 or later) to change when a still-running call becomes a background task, 120000 milliseconds by default. Here `0` really is an off switch, and in an interactive terminal session it also makes Claude wait for MCP tasks.